**Our type hints use `anthropic.Transport` and `anthropic.ProxiesTypes`. They're gone in the Python SDK 1.x, so I assume I import the equivalents from `httpx`?**

Import them from `httpx2`. In 1.x, the HTTP layer of the `anthropic` Python SDK moved from `httpx` to `httpx2`, its maintained fork, and the replacements for these names come from that package:

| Removed in 1.x | Replacement |
|---|---|
| `anthropic.Transport` | `httpx2.BaseTransport` |
| `anthropic.ProxiesTypes` | `httpx2.Proxy` |
| `anthropic._types.AsyncTransport` | `httpx2.AsyncBaseTransport` |
| `anthropic._types.ProxiesDict` | `httpx2.Proxy` |

Update the imports along with every reference to the old names. Remember to search for the two names under `anthropic._types` as well, and use `httpx2.AsyncBaseTransport` wherever the transport is the async one.